Whether a Zoom meeting or session launches after a preflight check depends on a decision with three possible results, `allow`, `warn` and `block`. That decision comes once device diagnostics have run and the network probe's final report has been collected, and launch goes ahead only where it is permitted. The partner-built Zoom plugin for Claude calls this decision the readiness policy and places it fourth among the five steps of its Probe SDK preflight readiness gate.